# Questions and answers on Zoom Video SDK delegate callbacks for Windows

The answers describe `IZoomVideoSDKDelegate`, the callback interface documented in the Zoom plugin of anthropics/knowledge-work-plugins.

**What range does the audio level use?** `onAudioLevelChanged` reports a `level` from 0 to 9, together with `bool bAudioSharing` and the user `pUser`.

**How does an app learn about muting and speakers?** Mute and unmute trigger `onUserAudioStatusChanged`, and a new active speaker triggers `onUserActiveAudioChanged`. A host's request to unmute triggers `onHostAskUnmute()`.

**Which callbacks track devices?** There are five: `onMicSpeakerVolumeChanged`, `onAudioDeviceStatusChanged`, `onTestMicStatusChanged`, `onSelectedAudioDeviceChanged` and `onCameraListChanged`. Multi-camera stream status is reported by `onMultiCameraStreamStatusChanged`, whose last argument is an `IZoomVideoSDKRawDataPipe*`.

**What about files, phones and CRC devices?** File transfers report through `onSendFileStatus` and `onReceiveFileStatus`. Phone invitations use `onInviteByPhoneStatus`, and `onCalloutJoinSuccess` fires when a callout user joins. CRC device status uses `onCallCRCDeviceStatusChanged`.

**How does a whiteboard export arrive?** It comes with a format, a data pointer and a length. The other whiteboard callback, `onUserWhiteboardShareStatusChanged`, reports whiteboard share status.

```cpp
void onWhiteboardExported(ZoomVideoSDKExportFormat format,
                          unsigned char* data, long length) override {
    // Called when whiteboard export completes
}
```

**Which callbacks handle annotation?** `onAnnotationHelperActived` (spelled that way) and `onAnnotationHelperCleanUp` cover the helper's activation and cleanup. `onAnnotationPrivilegeChange` and `onAnnotationToolTypeChanged` cover privilege and tool type.

**Where are breakout rooms?** The SDK calls them subsessions, and their callbacks include `onSubSessionStatusChanged` and `onSubSessionManagerHandle`.